Before sharing his patch, a first-time contributor wants to check that he has not broken anything. He is unsure what the automated checks talk to and whether he must start something in another terminal beforehand.

In anthropics/anthropic-cli, the GitHub repository for `ant`, the official Claude Platform CLI, tests run against a mock server. That stand-in server is set up from the OpenAPI spec. He runs the tests with one script:

```sh
$ ./scripts/test
```

The contributing guide says that most of the time the test script manages the mock server for the contributor. He usually does not need to launch it separately, and running `./scripts/test` is typically the only step.